# Questions and answers: User provisioning settings in Claude and Claude Console

**Where is the provisioning mode set?**
In the User provisioning area of the organization's settings. Claude places it under Organization settings > Organization and access (claude.ai/admin-settings/organization), and Claude Console places it under Identity and access (platform.claude.com/settings/identity). The choices are Invite only, Just-in-time (JIT) and SCIM directory sync, with SCIM unavailable on Team plans.

**Why is there no Enable group mappings toggle?**
It shows up in User provisioning only after JIT or SCIM directory sync is selected. The option lets membership in Identity Provider (IdP) groups decide a user's role or seat tier, and either automated mode can be paired with it.

**Which seat types can groups be mapped to?**
That depends on the Claude plan. The Team plan and the seat-based Enterprise plan both have Premium and Standard seats. The usage-based Enterprise plan with two seat types has Chat and Chat + Claude Code. The usage-based Enterprise plan with a single seat type has just one, named Enterprise.

**Is seat mapping required?**
No. Assign seat tiers to IdP groups is optional on the plans where it applies, which is all of them except single-seat Enterprise. To use it, click "Add" next to a seat type and select the IdP group that should receive it.

**What seat does a user get if they are in no seat type group?**
The highest available type, by default. An organization that wants certain people on a particular tier should put them in a group mapped to it.

**How does single-seat Enterprise handle seats?**
Seat type mapping has no role there. Each provisioned user is automatically assigned an Enterprise seat, on the condition that the organization has one available.